**A developer left last week and has been removed from our org. I'm guessing I can't look up their plugins by user ID anymore?**

You still can. List Plugins (`GET /v1/organizations/plugins`), part of the Claude API for Claude Enterprise organizations, has an `owner_user_id` query parameter that limits the results to Plugins in one member's personal plugin marketplaces, and it accepts the ID of a removed member. Member IDs carry the prefix `user_`:

```bash
curl "https://api.anthropic.com/v1/organizations/plugins?owner_user_id=user_01WxYzAbCdEfGhJkMnPqRsTu" \
    -H 'anthropic-version: 2026-10-21' \
    -H "Authorization: Bearer $ANTHROPIC_API_KEY"
```